**No identity assertion could be issued for an MCP server**

Sometimes a user loses MCP server access at renewal because the identity assertion, the statement issued on the user's behalf under enterprise managed authorization (auto-connect), cannot be produced. The user's membership in the organization might not be confirmable, or the server's authorization server might differ from the one an administrator confirmed. No token exchange is attempted in that case. The Claude Compliance API (`GET /v1/compliance/activities`) reports it for failed renewals and, for some reasons only, for a first connection, putting the specific reason in `error_subtype`. On the `mcp_server_managed_auth_token_exchanged` activity, `error_type` is then "identity_assertion_refused".